**My browser agent crashed with `ToolsetUsageError` instead of passing an error to Claude. I thought the tool runner caught everything?**

It leaves this one alone. In the beta browser toolset of Anthropic's Python and TypeScript SDKs, neither the tool runner nor `tool_result` (TypeScript: `toolResult`) catches `ToolsetUsageError`. It reaches their caller, the run stops, and Claude reads nothing.

Check four causes. The SDK raises it for a configuration error, for misuse of the SDK during a call, and for a call made after `close`. It also raises it when your state report method, `_browser_state` (TypeScript: `browserState`), raises any exception at all. Even a `ToolError`, which lets the run continue when a member raises it, stops the run from there.